**The `@mcp.prompt` decorator**

`@mcp.prompt` is the decorator that defines a prompt inside a Python Model Context Protocol (MCP) server. A prompt is a set of user and assistant messages that clients can request, and the decorated function produces its content from the arguments a client provides. As an example, the decorator can name a prompt "format", implemented by a function called `format_document`, whose purpose is rewriting a document in Markdown. Clients request it by the name "format".